The general counsel of a retail chain is asked whether his staff may forward a machine-drafted privacy memo straight to the business as the department's answer. He wants to know what the tool itself claims its work is.

The README of the `privacy-legal` plugin, part of Anthropic's Claude for Legal, answers in bold: "Every output is a draft for attorney review — cited, flagged, and gated — not a legal conclusion." It divides the labor into two parts. The plugin reads the documents, applies the team's playbook, finds the issues and drafts the memo. A lawyer then reviews, verifies and decides. For the general counsel, a memo from `privacy-legal` goes to one of his attorneys first, and the conclusion belongs to that attorney.